Four questions point toward a Significant Risk (SR) finding for a medical device when the answer is yes. Is it a permanent, invasive or longer-than-30-day implant? Does it sustain or support life? Is it substantially important to diagnosis or treatment? Could serious injury or death follow from its failure? A fifth check has no yes-or-no signal: it asks whether similar devices were classed as SR or Non-Significant Risk and matches that precedent. Claude applies these five factors in the IDE Risk Determination step of the clinical-trial-protocol skill, found in anthropics/healthcare.